**We're reconsidering FIFO for our crypto holdings. What cost basis strategies can I switch between from Claude Code with the TRES Finance Plugin?**

The `tres-cost-basis` skill in the TRES Finance Plugin manages cost basis calculation in TRES Finance, and it lets you view or change the strategy. Its description names six strategies:

- FIFO
- LIFO
- AVG
- MAX_GAINS
- MAX_LOSSES
- FIFO_IMPAIRMENT

Changing the strategy is only part of what the skill covers. It can also check the status of cost basis calculation, trigger a recalculation and review financial issues in TRES Finance.